**So I'd love my Claude agent to work on our GitHub repo. How do I get the code into its session? I'm using the PHP SDK with Managed Agents.**

Mount the repository as a session resource, meaning an item attached to the session through the `resources` argument. In Claude Managed Agents (beta), you add a `github_repository` entry when creating the session:

```php
$session = $client->beta->sessions->create(
    agent: $agent->id,
    environmentID: $environment->id,
    asyncTools: ['type' => 'enabled'],
    vaultIDs: [$vault->id],
    resources: [
        [
            'type' => 'github_repository',
            'url' => 'https://github.com/org/repo',
            'mount_path' => '/workspace/repo',
            'authorization_token' => 'ghp_your_github_token',
        ],
    ],
);
```

The `url` picks the repository, `mount_path` sets where it is mounted, and `authorization_token` carries your GitHub token. The agent and environment already exist at this point, and the vault in `vaultIDs` holds the GitHub MCP credential.